Firmware reviews at a drone manufacturer are about to get more rigorous: the review agent on Claude Opus 5.6 will switch to its most thorough reasoning. The per-response output limit is still 8,000 tokens from the prototype days, and the job allowance is a generous 300,000.

The large allowance doesn't make up for the small limit. The allowance is a task budget (beta), which spans the whole agentic loop, while `max_tokens` is a hard cap on each request. At `xhigh` or `max` effort, the parameter that sets how deeply Claude reasons about each step, `max_tokens` should be at least 64k so Claude has room to think and act within every request. In Python:

```python
with client.beta.messages.stream(
    model="claude-opus-5-6",
    max_tokens=128000,
    output_config={
        "effort": "max",
        "task_budget": {"type": "tokens", "total": 300000},
    },
    messages=[{"role": "user", "content": "Review the motor-control firmware."}],
    betas=["task-budgets-2026-03-13"],
) as stream:
    response = stream.get_final_message()
```